**An owner approved a connector request in claude.ai, yet I see no "resolved" event in the Activity Feed. Bug?**

That's the normal behavior. An owner approves a request by adding the connector in claude.ai, and this ordinarily records just one activity in the Compliance API's Activity Feed: `mcp_server_created`. So the absence of `admin_connector_request_resolved` doesn't mean the request went unanswered.

`mcp_server_created` has two triggers: an owner adding the connector in claude.ai, or a key's approval adding it. The second case refers to an Enterprise Admin API key approving through the Connectors API, which is in beta for Claude Enterprise and unavailable with HIPAA readiness enabled. To follow approvals by owners as well as keys, watch both activity names.